**Q: Can I drop the EFS setup file into our existing Terraform directory and type my usual commands?**

Use an empty folder instead. For customer-owned storage on Google Cloud under Enterprise Frontier Safeguards (EFS, in beta), the steps in the Claude Console's **Connect storage** dialog are:

1. Select **Terraform**.
2. Enter your Google Cloud project's ID. The project number was handled earlier in the dialog.
3. Download `customer-bucket-setup-gcs.tf` to an empty folder.
4. Run the setup commands from that folder.

There is no need to work out the arguments yourself, because the dialog shows the two `terraform` commands with your own values in place. Copy them from there.